Ingrid, an HR coordinator at a manufacturer, compares this month's training export with last month's. A machinist who was listed as having earned a badge now appears as merely finished, and the badge date is blank. She suspects a corrupted file.

The file is the CSV download from Claude Academy Org reports, which has one row per learner per course, and this pattern has a known cause. If a learner's badge is deleted, their row shows Completed in the `state` column with an empty `badge_issued_at`, the column for the date the badge was issued. The row stays that way until the learner claims a new badge.

The machinist still counts as having completed the course. If Ingrid's tally includes only rows whose state is Badge earned, it misses him for now, so a count of finishers should include Completed rows too.